Seasonal staff at a plant nursery get a five-minute briefing each morning, and the manager's app fakes the slides by pouring Claude's bullet points into a fixed template. The developer would prefer a real PowerPoint file from a single request.

The pre-built `pptx` Agent Skill does this on the Messages API. A skill is a package of task instructions and files, and it runs through the code execution tool. The full Python call for Claude Opus 5.6, with X standing for the day's topic:

```python
response = client.messages.create(
    model="claude-opus-5-6", max_tokens=16000,
    container={"skills": [{"type": "anthropic", "skill_id": "pptx", "version": "latest"}]},
    tools=[{"type": "code_execution_20260521", "name": "code_execution"}],
    messages=[{"role": "user", "content": "Create a 3-slide presentation on X"}],
)
```

It takes no beta header. `container` selects the skill, and `tools` supplies the means to execute it. The deck is written inside the container; the app passes the file ID from the response to `client.files.download(file_id)`.